**An Annotated Tour of the Clinic Intake Summary Template**

The `/legal-clinic:client-intake` skill, from the legal-clinic plugin in Anthropic's claude-for-legal repository, writes its result into a fixed markdown template. Its headings run in this order.

1. **Bottom line** comes first.
2. **Client's situation (in their words)** preserves the client's narrative before any legal categorization.
3. **Legal issues identified** lists primary issues, then cross-practice-area flags. Each cross-area flag carries the note "[UNCERTAIN: whether clinic handles this or refers — professor call]".
4. **Key facts** is a table with columns for fact, source and documentation.
5. **Conflict check** names opposing and related parties.
6. **Triage** gives the classification and any driving deadline.
7. **Deadlines to log** holds the commands for the deadlines skill.
8. **Jurisdictional notes** gathers state-specific or local-rule issues.
9. **Supervision flags** reports which flags fired.
10. **Verification prompts for the student** is a checklist to finish before analysis.
11. **What this summary does NOT do** states that case acceptance rests on the student's analysis and the professor's judgment.

Items 3 and 8 share a rule: each statutory, ordinance, regulatory, rule, or case citation needs a provenance tag recording its origin. Text a supervisor uploaded is `[user provided]`; text fetched that session from an official site is `[statute / regulator site]`; a tool result in the conversation gets a research-connector tag like `[CourtListener]`; and the default for anything else is `[model knowledge — verify]`. The template's sample issue line shows the form:

```
RLTO §5-12-080 `[model knowledge — verify]`
```

These tags let a supervising attorney without a connector to verify against see which cites to check first. When a session has no reachable research connector, Claude is told to record that in the reviewer note's Sources line and not to emit a separate banner.